**Q: I want a "complete the table" task on a Word worksheet from the `k12-lesson-differentiation` skill. Could I just type a markdown table into the text?**

A: On the Word path, that would print literally on the page and fail print-safety. The same holds for box-drawing characters, ASCII art and symbol glyphs such as ■ and □ used to draw a table inside a `text` field. Tabular content, meaning data tables, "complete the table" tasks and row-and-column organizers, must be a `table` block in `differentiation.json`:

```json
{"type": "table", "headers": ["Input", "Output"], "rows": [["", ""]]}
```

A row of empty strings, like the one shown, renders as ruled writing space for students.